A quality manual should not be read cover to cover just to find a certificate date. The Claude for Manufacturing plugin avoids this by having Claude look at no more than a header row or first page initially, sorting each uploaded file by type and destination step. Full reading is reserved for files that have a destination, and it is limited to that step's needs. Unidentifiable files are named on the gaps list with a one-line question. The `onboarding` skill calls this approach "classify first, deep-read second".